Async tools on the Claude Messages API aren't available with two other features: batch processing and compaction on demand. Async tools are the feature in which an application answers a slow custom tool call right away with `status: "running"`, Claude keeps working, and the application sends the result when it's ready. A design that relies on batches or on compaction on demand can't combine either one with this pattern.